To have @claude search every connected source, read the documents it finds and report which results were relevant, three Glean Client REST API endpoints are used: `/rest/api/v1/search`, `/rest/api/v1/getdocuments` and `/rest/api/v1/feedback`. Glean offers many other Client API endpoints, such as chat, collections, people and autocomplete, but a backend that is only Glean-compatible may lack them. The skill built on this set of three is enterprise-search, part of the enterprise-search plugin in the anthropics/claude-tag-plugins repository on GitHub.